What the preserved-thinking check looks at is the conversation exactly as the client sent it to the Claude API. Only some Claude models run the check; Anthropic's Preserved thinking page says which. On those models, server-side context editing (clearing old tool uses or thinking) and server-side compaction (summarizing and continuing) are not treated as edits to history, which makes them the safe way to clear context. A client that performs the same trim itself before sending has made an edit.